**A separate text block for updated context**

A text block of its own, inside the user message about to be sent and after any tool results, is where an updated date, file, or other value goes on Claude models with preserved thinking, such as Claude Sonnet 5.6. Build `system` and the first message once and send them unchanged on every Claude API request. State the value only when it changes, and leave it there.

```json
{
  "role": "user",
  "content": [
    { "type": "text", "text": "Environment update: the current branch is now release-2." },
    { "type": "text", "text": "Run the tests again." }
  ]
}
```